Last quarter, Dev learned halfway through a call that the customer had an angry support case open, and the contract was due in three weeks. He wants that kind of news in front of him before the week starts, not buried in the notes for the sixth meeting.

The weekly-prep-brief skill in the partner-built Common Room plugin, in Anthropic's knowledge-work-plugins repository, has a briefing guide with a list of week overview priorities: situations Claude is told to flag prominently at the top of the brief. The list includes a trial expiring within 7 days, a renewal due within 30 days, and detected churn risk signals, meaning signs that a customer may leave. It also includes open critical support tickets and unresolved escalations. A renewal three weeks out, with a critical ticket or an unresolved escalation, would be flagged on both counts.